**Q: How do I tell from the Update Federation Rule response which workspaces a Claude API federation rule is enabled for?**

The `FederationRule` object returned by `POST /v1/organizations/federation_rules/{federation_rule_id}` carries three workspace fields:

- `applies_to_all_workspaces` is a boolean. When true, the rule is enabled for every workspace in the organization, including ones created later.
- `workspace_id` is a single string.
- `workspace_ids` is an array of strings.

For rules enabled through `workspace_ids` or `applies_to_all_workspaces`, the target service account must be a member of the workspace that the minted token is scoped to, and it is implicitly a member of the default workspace. Rules with only the legacy `workspace_id` binding do not enforce this. Sending `workspace_id` in an update returns 400 if the rule is enabled for more than one workspace; use the `/federation_rules/{federation_rule_id}/workspaces` sub-resource instead.